Fatima handles accounts payable at an engineering firm. The developers have started calling Claude through the company's Google Cloud project, so she has opened a vendor record for Anthropic and is waiting for a bill that hasn't come.

For Claude Models on Google Cloud (Anthropic managed), it won't come. Anthropic operates the Claude API in this service, but billing goes through Google Cloud Marketplace. The charges appear on the Google Cloud bill, and Anthropic doesn't send a separate invoice for them.

Fatima should look for the spending on the firm's Google Cloud bill. She should also expect charges from the first day, because what developers use while setting up is billed too. A test request sent to confirm the setup counts as usage, and so do the prompts developers send from Claude Code through the project.